**After I set `azure_base_url` in the Claude for M365 manifest, what will my gateway actually receive?**

Every Microsoft Foundry request from the Claude Office add-in arrives at `<azure_base_url>/v1/messages`. Without that parameter, the same traffic goes to `https://<resource>.services.ai.azure.com/anthropic/v1/messages`.

The credential and headers match what the add-in would send straight to the Foundry resource. If the deployment uses an API key, your gateway sees it in the `x-api-key` header. If you use keyless sign-in, where each user authenticates with their own Microsoft Entra ID token, the gateway sees that token as `Authorization: Bearer`. For example, a base URL of `https://ai-gateway.example.com/foundry/anthropic` produces requests to `https://ai-gateway.example.com/foundry/anthropic/v1/messages`.